`license` is a string field in `plugin.json`, the manifest of a Claude Code plugin, and it holds the plugin's software license as an SPDX identifier such as `"MIT"`. The full list of identifiers is at https://spdx.org/licenses/. For a plugin with multiple licenses, the plugin-dev plugin's manifest reference shows the identifiers joined by `OR` inside parentheses.

```json
{
  "license": "(MIT OR Apache-2.0)"
}
```